**Can I parse structured output from Claude Opus 5.6 without checking anything first?**

*I thought structured outputs always match my schema, so I parse the JSON right away. Is that safe on Opus 5.6?*

Check the stop reason first. In rare cases a Claude Opus 5.6 response doesn't match your schema, and it can then carry the stop reason `schema_enforcement_failed`. Claude Opus 5.5 doesn't return that value, so code written for it probably has no branch to handle it. Amazon Bedrock behaves differently and returns an error instead.

Both structured outputs and strict tool use are affected. In Python, with `response_data` as the response JSON decoded into a dictionary, the guard can be this small:

```python
if response_data["stop_reason"] == "schema_enforcement_failed":
    raise ValueError("Response did not match the schema")
```

Run a check like this, and handle the failure, before parsing JSON or executing a strict tool call.